**Negative lookahead in `pattern`: supported?**

*I want strings that don't start with "tmp", so I wrote `(?!tmp)` in my Claude structured outputs schema.*

No. The `pattern` keyword leaves out four groups of regex features:

* Lookahead and lookbehind assertions, such as `(?=...)` and `(?!...)`
* Backreferences to groups, such as `\1` and `\2`
* Word boundaries, `\b` and `\B`
* Complex `{n,m}` quantifiers with large ranges

Your expression falls in the first group. Describe the allowed shape with supported pieces (character classes, groups, `*`, `+`, `?`, and simple `{n,m}`), then test for the unwanted prefix in your own code. Complex patterns might result in 400 errors, and some rules differ on Claude 5.5 and earlier models.